**Q: Where do I see if a connector I already added to Claude is Community?**

Open your connectors list at claude.ai/customize/connectors/yours. Community connectors display a **Community** label there, and the same label appears on them in the Claude Connectors Directory, so you can spot them both before and after connecting.

If you want to know what the label implies, go to the connector's own page, where Claude explains its meaning. In short, a Community connector comes from a third-party developer and was screened by Anthropic before listing, but it wasn't reviewed in depth. Verified connectors look different: they show a checkmark next to their name.